**Getting an agent off the laptop**

Luis built a research agent with the Claude Agent SDK, and it only runs while his laptop is open. Colleagues want to call it now, and his company's platform team may eventually run it on their cluster. He worries about rewriting it at each step.

The Claude Cookbook recipe "Hosting your agent" (May 2026) is written for Claude Agent SDK developers in this position. It deploys a research agent through three tiers of operational maturity: Docker, Modal and Kubernetes. The container image and the HTTP interface stay the same at every tier. Following that approach, Luis packages his agent once as a container image with an HTTP interface, runs it with Docker, and moves the same image to Modal or Kubernetes as needs grow, while colleagues keep calling the same interface.